`claude_chat_deleted` (object `ClaudeChatDeleted`) is the activity in Anthropic's Compliance API feed, `GET /v1/compliance/activities`, which records that a Claude.ai chat conversation was deleted. It carries `claude_chat_id` for the deleted conversation and an optional `claude_project_id` for the project the chat belonged to, if any. A separate type, `claude_chat_deletion_failed` (object `ClaudeChatDeletionFailed`), records that a request to delete a Claude.ai chat conversation failed.